**STS issued a token, yet the Claude API refused it**

A Lambda function obtains a token from AWS STS without trouble, then its Workload Identity Federation exchange with the Claude API is denied. On the AWS side, the usual explanation is that two URLs differ: the STS issuer URL unique to that AWS account, and the one recorded in the federation issuer's `issuer_url` field at Anthropic. Anything short of an exact match fails. This failure is called an `iss` mismatch, after the token's issuer claim.